Adding a proxy or a custom transport shouldn't cost you the timeouts and connection limits that the Anthropic Python SDK sets by default. A raw `httpx2.Client` or `httpx2.AsyncClient` isn't the recommended choice for that reason. The classes that ensure the SDK's defaults are kept are `DefaultHttpxClient` and `DefaultAsyncHttpxClient`. Pass one as `http_client` when constructing the client, or apply it on a per-request basis with `with_options()`:

```python
from anthropic import Anthropic, DefaultHttpxClient

client = Anthropic()

client.with_options(
    http_client=DefaultHttpxClient(proxy="http://my.test.proxy.example.com")
)
```